**The diff that the user never saw**

Asked what changed, an agent runs a command that prints the diff and treats the question as answered. The product folds tool results away, so the user sees almost nothing. Claude Fable 5.1 might behave this way unless it is told that output is collapsed or hidden. Each time you return such output, follow it with a note explaining that the user sees a few lines at most and that anything they must read belongs in the reply. Deliver the note as a turn-scoped system message, the beta Claude API feature set with `clear_at: "next_user_message"`.